**Q: How is the 20-task tau2-bench airline subset in the Picking the Right Model workshop split by difficulty, and why is task 7 missing?**

The eval-audit-and-sweep skill groups the tasks by how many of 3 baseline trials Haiku passed. The 20 tasks break down like this:

- 5 hard-but-solvable tasks, which Haiku passed 0/3 and Opus at high effort passed 2-3/3
- all 5 tasks that Haiku passed 1/3
- all 8 tasks that Haiku passed 2/3
- 2 easy anchors

Task 7 was excluded because no configuration solved it. The Haiku and Opus models in the workshop's sweep are `claude-haiku-4-5` and `claude-opus-4-7`.